Google Cloud's domain-restricted sharing policy limits IAM grants to members of your own organization. It explains why a command that you run to link a Google Cloud project in Claude Platform's Verification Portal can fail. The error text takes one of two forms: “do not belong to a permitted customer” or “not in permitted organization”. Either wording points to this policy.